# Cloud Recording in the Zoom Video SDK for Windows

Cloud recording in the Zoom Video SDK for Windows saves the recording of a session to Zoom's cloud storage. An application can start and stop the recording from code, deal with recording consent, and receive notifications when the recording status changes.

Three conditions must hold before any of this works. Cloud recording has to be enabled for the session. The user needs recording privileges, either by being the host or by having been granted permission. Finally, a valid Zoom account with cloud recording quota is required.

With those conditions met, a recording passes through four steps:

1. Check `canStartRecording()`.
2. Begin the recording with `startCloudRecording()`.
3. Handle consent inside the `onCloudRecordingStatus()` callback.
4. End the recording with `stopCloudRecording()`.

The first, second and fourth steps are calls that the application makes. The third is a callback that the application implements, so consent is handled when the status notification arrives.

Working C++ code for controlling cloud recording in sessions is included in the partner-built Zoom plugin in Anthropic's knowledge-work-plugins GitHub repository, a Claude plugin for planning, building and debugging Zoom integrations. The example lives at `skills/video-sdk/windows/examples/cloud-recording.md` inside the plugin. It points to `VSDK_CloudRecording`, in Zoom's `videosdk-windows-rawdata-sample` GitHub repository, as the official sample.